**Q: My understanding is that the `ai-governance-legal` plugin reaches the legal conclusion and I can just forward its memo to the business. Correct?**

No. The README for `ai-governance-legal`, the AI Governance Plugin in Anthropic's claude-for-legal repository, says in bold: "Every output is a draft for attorney review — cited, flagged, and gated — not a legal conclusion."

It divides the labor this way. The plugin reads the documents, applies your team's playbook, finds the issues and drafts the memo. A lawyer then reviews, verifies and decides. A memo from the plugin is therefore the starting material for an attorney's review, and the decision about what it concludes stays with that attorney.